A company that can't accept the terms of the beta Enterprise Frontier Safeguards (EFS) program, because its Verification Portal page says **You're approved** with **Set up organizations**, may still have one benefit within reach for its Claude requests through a vendor. That benefit involves no terms at all. It depends on Legacy zero data retention (Legacy ZDR): the vendor needs it and must have finished its own steps with Anthropic. Models that require retention (Covered Models) then run under it, though the coverage leaves out Cyber Verification Program requests. This is the data retention exemption.